A front-end developer named Rahul uses Claude Code in VS Code and has written his own guidance for browser testing. He would like the extension to stop adding its browser instructions to his session's messages, but he still needs the tools that drive the browser.

The control he needs is `CLAUDE_CODE_DISABLE_CFC_PROMPT`. Claude Code version 2.1.314 changed it in VS Code so that it also stops the extension from adding the Claude in Chrome instructions to a session's messages. The browser tools stay available. With `CLAUDE_CODE_DISABLE_CFC_PROMPT` in effect on 2.1.314, Rahul's session messages no longer receive the Claude in Chrome instructions from the extension, and he keeps the browser tools for his testing work.